The on-call engineer for a story-writing game is paged about hundreds of reasoning mismatches overnight, only to find that a handful of long play sessions produced all of them. The game uses the Claude API with Claude Fable 5.1.

The alert is counting the wrong thing. Under preserved thinking, each `thinking` block is bound to the conversation before it, and one edit to an earlier turn invalidates every block after that point. The same stale block then fails again on every later request that replays it, so a raw count overstates the damage. In production, the alert should fire on the first `prefix_binding_mismatch` entry per conversation. The engineer can track which conversations have already reported one and ignore the repeats. This matches the useful unit of measurement: whether a conversation broke, and at which turn.